**A job queue delivers the same turn twice**

Invoice-matching steps at a logistics startup run through a queue. When one step is slow, the queue hands the job to a second worker, and that worker's Claude API call fails with a 400 while the first is still busy.

Both workers are continuing the same message thread. Message threads (Messages API beta, header `message-threads-2026-08-12`) keep the conversation on the server, and each turn names the previous response `id`. The code `thread_continue_in_flight` says that another continue request from this `id` has not finished. Usually that request is the application's own earlier attempt, as it is here.

The second worker can stand down, let the first request complete, and have the next step continue from the `id` that it returns. The alternative is a replay: the full conversation, `system` and `tools` in a new request with `"thread": {"type": "create"}`.